**Is skipping cells worthwhile if each eval run is inexpensive?**

Skipping cells saves few dollars when a Claude app's eval costs little. One measured program could pay for every model tier and effort combination with roughly $20 in total. The argument for a structured path in that case rests on method rather than money: the search follows rules that can be registered ahead of time. That discipline is the chief benefit of using the model × effort staircase walk on a cheap eval.